**Design note: effort for a search agent on Claude Opus 4.7**

**Context.** The agent answers questions by calling tools repeatedly and searching a knowledge base. It runs on Claude Opus 4.7 through the Messages API of the Claude API. The open question is the value of `output_config.effort`, the parameter that sets how many tokens the model spends.

**Decision.** The agent starts at `xhigh`. On Claude Opus 4.7 that level is the recommended starting point for coding, agentic work and exploration, a group that includes repeated tool calls, detailed web search and knowledge-base search. We accept that it consumes meaningfully more tokens than `high`.

**Why effort matters for tools.** The setting shapes the tool calls themselves and the text around them. Lower levels lean toward fewer calls, merged operations, no preamble and terse confirmations. Higher levels might issue more calls, lay out a plan first, summarize changes in detail and comment code more fully.

**Rejected option.** We did not choose `max`, which is meant for frontier problems. On Claude Opus 4.7 it usually brings significant extra cost for a relatively small quality gain, and it can cause overthinking on some structured-output or less intelligence-sensitive tasks.

**Output limit.** At `xhigh` or `max`, Claude Opus 4.7 needs a large `max_tokens` to think and act across subagents and tool calls. We begin at 64k tokens and adjust from there.

**Slow steps.** If a step reasons too shallowly on a complex problem, the remedy is higher effort rather than prompt changes. Only a step that must stay at low effort for latency gets an added line such as "This task involves multistep reasoning. Think carefully before responding."